DirectBooker's listing in the Claude marketplace says the plugin unlocks member prices and special packages that are available only when a traveler books directly with the hotel. The listing builds its pitch around direct booking, which it claims brings better rates and better service. Its headline puts it this way: "Book hotels direct for better rates and better service".